Two developers share a project for a dog-grooming booking service, one on a Mac and one on Windows. They want matching instructions for bringing up their local test setup and confirming it works, rather than scrolling through unfiltered logs.

They are trying MCP tunnels on Claude Platform (research preview), which connect Claude to a private MCP server through two containers, the proxy and cloudflared. The quickstart starts everything with one command and filters each container's log for one phrase. On macOS or Linux:

```bash
docker compose up -d
docker compose logs mcp-proxy | grep "route configured"
docker compose logs cloudflared | grep "Registered tunnel connection"
```

In Windows PowerShell, `Select-String` takes the place of `grep`:

```powershell
docker compose up -d
docker compose logs mcp-proxy | Select-String "route configured"
docker compose logs cloudflared | Select-String "Registered tunnel connection"
```

An empty result right after startup calls for a rerun, since the containers need a few seconds.